# The life of a Claude Code organization sign-in

An organization can manage Claude Code in the terminal and in VS Code from the Enterprise Admin Console. A developer signs in to the organization from Claude Code. Claude Code then follows the console settings and sends model requests to the organization's connection, meaning the provider or gateway on the console's **Connection** page.

**Staying current.** Each launch of Claude Code fetches the latest console settings. A session that stays open looks for updates once an hour and picks up most of them without restarting. Three kinds of change wait for the developer's next start: the connection, the **Model list**, and the OpenTelemetry export.

**Depending on Anthropic at startup.** A signed-in developer whose computer can't reach Anthropic to download the settings can't start Claude Code.

**Expiring.** A sign-in is good for about a month at most. Once it has ended, Claude Code prints a message that begins `Claude Code didn't start because your organization sign-in has ended` and exits. Every later start fails the same way until the developer signs in to the organization again, switches to their own account, or signs out. Where the computer's managed settings set `enforceAnthropicSignIn`, the message offers only the first of those steps.

**No fallback.** Having other credentials on the computer doesn't help. After expiry, Claude Code won't move to the developer's personal cloud provider account, and it won't move to a provider or key in managed settings that name the organization. It refuses to start on those computers too. A scheduled job or CI job that runs under the developer's sign-in is blocked in the same way.

The repeated refusal applies from Claude Code 2.1.336. Earlier versions refuse one start at most and can then run without the organization's connection.